**Q: For consistency I'm adding the same `requestOptions` transporter to every Managed Agents call in my PHP app, approvals included. Necessary?**

It isn't. In the Anthropic PHP SDK, the Guzzle client built with `['stream' => true]` solves one problem: the default buffered client never returns on the open-ended session event stream. Only `streamStream()` opens that stream, so only `streamStream()` needs the streaming transporter. The other beta Claude Managed Agents calls keep the default HTTP client. That includes `events->send()`, whether it carries a user message or a tool confirmation.

```php
// Streaming transporter required
$stream = $client->beta->sessions->events->streamStream(
    $session->id,
    requestOptions: ['transporter' => new GuzzleHttp\Client(['stream' => true])],
);

// Default client, no requestOptions
$client->beta->sessions->events->send(
    $session->id,
    events: [[
        'type' => 'user.message',
        'content' => [['type' => 'text', 'text' => 'Summarize the repo README']],
    ]],
);
```